Sofia, an analyst on a pharmaceutical project team, has two questions for a planning meeting. Which rival medicines already crowd a disease area, and could an existing drug be useful for a different illness?

Both fall under competitive intelligence and drug repurposing, which the ChEMBL connector in Claude supports. The connector draws on EMBL-EBI's ChEMBL database to help analyze therapeutic landscapes and identify repositioning opportunities. With it connected, Sofia can ask Claude:

- "What are all the approved drugs for treating hypertension? Show their mechanisms of action"
- "Find the mechanism of action for pembrolizumab and identify all other compounds targeting the same protein"
- "Search for approved oncology drugs that also show bioactivity against inflammatory disease targets"

The first two prompts map the competition, and the third looks for approved drugs with possible new uses.